A product manager at a legal software company assumes her tool's job is finished once a firm sends the document asking for a settlement amount, known as the demand. She is deciding whether later stages deserve attention. Emre Yamangil, Principal Machine Learning Engineer at EvenUp, argued in Anthropic's case study that they do: "The case doesn't end when the demand goes out, and neither does the opportunity to save a firm time on it." EvenUp's customers show what later work looks like. After filing suit, one California firm uses AI Drafts, EvenUp's Claude-supported drafting product, to sharpen arguments into mediation briefs, which helped settle a traumatic brain injury case well into six figures. The case study also reports discovery response time falling from 5 hours to 30 minutes.